A newsletter platform drafts subject lines and article summaries with Claude Sonnet 5.5. The developer is considering Claude Opus 5.6 and copies last month's spending into the forecast, assuming the newer model bills at the same rates.

The forecast needs new figures. Claude Opus 5.6 has higher prices than Claude Sonnet 5.5 for both input and output, so the articles sent in and the summaries returned are each priced higher. Claude Opus 5.6 is likewise more expensive on input and output than Claude Sonnet 5.6 and Claude Sonnet 5.

The direction differs for teams starting from Opus: Claude Opus 5.6 has the same prices as Claude Opus 5.5 and costs less per token than Claude Opus 5. The newsletter developer should redo the estimate with Claude Opus 5.6 prices before switching to `claude-opus-5-6`.